**Our EFS application is in review and we have Legacy ZDR. Can we use Covered Models in the meantime?**

Yes, but with data retention, unless your organization already holds an exemption. Covered Models are the Claude models that require data retention, and a pending Enterprise Frontier Safeguards (EFS, in beta) application doesn't change that.

An organization with Legacy zero data retention (Legacy ZDR) can turn on 30-day retention for a workspace. In that workspace, Anthropic retains prompts and responses.

Approval doesn't reset the setting. It remains on until you change it on the Claude Console's Data retention page at https://platform.claude.com/data-controls/retention.